**`error.details.error_code` in Update Project Tags responses**

`error.details.error_code` is the response body field where Update Project Tags, in Claude's Admin API, reports its specific error codes. Codes with HTTP status 400 include `cmek_key_disabled`, `invalid_tag_value` and `tag_key_archived`. The code `sandbox_egress_restricted` comes with HTTP status 403. Like any method, this one can also return the general HTTP errors. It is in beta for eligible Claude Enterprise organizations.